**Q: Coming from Python, where I pass `stream=True` to Claude's tool runner. Do I add a matching keyword in the Ruby SDK?**

You don't. In Ruby the beta tool runner is created with `model:`, `max_tokens:`, `tools:` and `messages:`, without a stream parameter, and streaming comes from calling `each_streaming` on it. The block receives a stream, and you iterate that stream's events. `Anthropic::Streaming::TextEvent` exposes `text`, and `Anthropic::Streaming::InputJsonEvent` exposes `partial_json`.

```ruby
client = Anthropic::Client.new

runner = client.beta.messages.tool_runner(
  model: Anthropic::Model::CLAUDE_OPUS_5_6,
  max_tokens: 1024,
  tools: [CalculateSum.new],
  messages: [{role: "user", content: "What is 15 + 27?"}]
)

runner.each_streaming do |stream|
  stream.each do |event|
    case event
    when Anthropic::Streaming::TextEvent
      print event.text
    when Anthropic::Streaming::InputJsonEvent
      print event.partial_json
    end
  end
  puts
end
```

`CalculateSum` is a tool class that you define yourself.